Searching AWS CloudTrail for records of Anthropic employees viewing your content is looking in the wrong place, because Claude Platform on AWS generates those records within the Compliance API. The Compliance API is also the destination for Claude Models on Google Cloud (Anthropic managed), where Google Cloud credentials are what you use to read the events. Both platforms are covered by the feature that writes these `anthropic_access` events, Access Transparency.